A genealogy research assistant runs very long sessions on Claude Managed Agents, reading record after record. When the developer reviews an odd answer late in a session, he wants to know whether the agent was still working from the full conversation or from a condensed version. So far he has guessed from the session's length.

An event marks that moment. Managed Agents emits `agent.thread_context_compacted` when the conversation history was summarized to fit the context. The event includes `pre_compaction_tokens`, which shows how much was squeezed.

He can watch for this event type on the session stream at `GET /v1/sessions/{id}/events/stream`, or look for it afterward in the list from `GET /v1/sessions/{id}/events`. Recording its `processed_at` timestamp together with `pre_compaction_tokens` lets him place the summarization on the session's timeline and check whether the odd answer came before or after it.